**Decision guide: restoring a disabled Anthropic telemetry destination**

A telemetry destination is an OpenTelemetry endpoint that belongs to an Anthropic organization. Each workspace's spans go to every enabled destination that covers the workspace, which means that a disabled destination is left out of those deliveries. The `anthropic_telemetry_destination` data source in Anthropic's Terraform provider (public beta) shows the situation in its `state` attribute, whose nested options are `enabled` and `disabled`.

**First, find out who disabled it.** Read `state.disabled.reason`. It tells whether a caller or the API disabled the destination and, in the API's case, why. The four nested options are `caller`, `invalid_address`, `redirect` and `sustained_failure`.

**Then choose how to get an enabled destination back.** Editing the Terraform configuration to flip the state is not a route, because Terraform does not change `state`. Two routes remain after the API has disabled a destination.

- *Use the Console or the API.* This enables the existing destination again.
- *Run `terraform apply -replace`.* This also results in an enabled destination, but by a different mechanism: the old destination is deleted first and a new one is then requested. If the API refuses the new one, export stops.

The order of operations decides between them. Replacement carries a risk that comes from deleting before creating, so the Console or the API is the choice when the aim is to re-enable the destination that already exists without removing it first.